The Claude Desktop `.pkg` goes to Macs through your MDM (mobile device management tool) when you deploy it over an earlier install in a third-party (3P) deployment. Deploy it without repackaging it. The package should be version 7.37095.0 or later and at least as new as the installed app, and Claude Desktop shouldn't be running during the deployment.